A wrong fact saved in CLAUDE.md, the configuration file of the commercial-legal plugin in anthropics/claude-for-legal, carries into every later output. For that reason, a checkable deadline, threshold, case name, statute number, rule citation, jurisdiction or registration number given by the user is to be sanity-checked before being recorded. Where it disagrees with what Claude understands or with something the user pasted, the scripted response is: "You said the threshold is X; my understanding is Y — can you confirm which goes in the profile? `[premise flagged — verify]`" This instruction is part of the plugin's cold-start-interview skill.